**Review comments on a draft ext-auth interoperability report**

A colleague plans to submit a report to the Model Context Protocol's Authorization Interest Group (Auth IG) on pairing three independent implementations of the ext-auth extensions (github.com/modelcontextprotocol/ext-auth). Here is my review.

**Overall shape: good.** An identity provider (IdP), an MCP client, and an authorization server, built separately and run end to end through the Enterprise-Managed Authorization ID-JAG exchange, is exactly the kind of pairing the group asks for in extension interoperability reports.

**Results: expand.** The draft only says whether the exchange completed. These reports are also meant to list IdP capability gaps, describe workarounds, and offer input for conformance scenarios. Please add those three items.

**Enterprise friction: keep.** The paragraph on admin consent flows and tenant isolation is useful. Requirements and pain points when MCP servers connect to enterprise IdPs like Keycloak, Ping, Okta, and Entra ID are in scope, and so are your remarks on SSO.

**Appendix A, console setup steps: cut.** The Auth IG works at the level of patterns and does not cover configuration walk-throughs for a particular IdP product. One sentence should move into the main text, though: the vendor's statement about what its IdP cannot implement. Constraints reported by vendors are accepted as deployment experience.

**Appendix B, unannounced roadmap and commercial terms: cut entirely.** This is non-public business information. The MCP Antitrust Policy places competitively sensitive or non-public business material outside the group's scope, so it should not appear in the report or in the discussion around it.